**Making a rule impossible to skip in Claude Code**

Suppose files must be formatted after every edit, including during a long unattended Claude Code run. Writing "always format after editing" in CLAUDE.md only asks for that behavior. Claude Code will usually comply, and "usually" falls short when no one is supervising the session. Guaranteed behavior comes from deterministic code that executes at a set moment in the agentic loop, whatever Claude decides to do. Claude Code calls such code a hook, and it turns a rule Claude usually listens to into one Claude can't skip.